A score of 90.2%, with perfect scores on 40% of tasks, marked the first time an Anthropic model passed 90% on Harvey's benchmark for real-world legal work. The model was Claude Opus 4.6, which Harvey tested in pre-production form during its early access period, as Anthropic reported on February 9, 2026. The benchmark that produced the figure is called BigLaw Bench.